A maker who wants a custom GIF character for Anthropic's example desk pet can start from the example character packs, which the claude-desktop-buddy repository keeps outside `src/` in a folder named `characters/`. Generators and converters also live outside `src/`, in `tools/`. One command uses both folders: it stages the `bufo` pack into `data/` and runs `pio run -t uploadfs` over USB, skipping the BLE round-trip.

```
tools/flash_character.py characters/bufo
```